**I had Claude fire off a bunch of quick updates to my other Claude Code session, and the transcript says `Too many messages to this session just now`. Did I break something?**

Nothing is broken. A rapid burst of cross-session messages to one session on your machine reached what that session's inbox accepts, so Claude Code refused the next send. The receiving session got nothing from that refused message. The refusal appears in the sending session's tool result rather than as a terminal banner.

Usually you don't need to act, because Claude batches the remaining content into one message or waits before sending more. Since you prompted this burst yourself, ask Claude to combine what's left into a single message.